**Which Claude Code version gives Fable and Opus the large window on a gateway?**

Claude Code v2.1.287 or later, installed on the developer's machine, is what Fable models and Opus 4.7 and later need before they default to the 1M token context window behind the Claude apps gateway. Sonnet 5 and later and Haiku 5.5 also default to 1M tokens on sessions through this self-hosted gateway. If a developer's Opus 4.7 or Fable session lacks the 1M default, the version to check is the one on that developer's own machine.